"There's no code here to test," reports a test-writing agent, although its session was created with the team's Git repository. The developer's application logged no failed request at all.

On a self-hosted Claude Managed Agents server, this points to how the worker was started. The worker is the process that runs the agent's tools in the session's container. A worker that starts without `cma-with-repositories` runs the session with no repository, and the client gets no error, so error handling in the application will not catch the mistake.

`cma-with-repositories` is the release archive's `image-build/with-repositories.sh`, which clones one session's repositories. Copy it to `/usr/local/bin/cma-with-repositories`, make it executable, and place it ahead of the worker's command:

```bash
cma-with-egress cma-with-repositories ant beta:worker run ...
```

Images that run the archive's `kubernetes/sandbox/worker.sh` already start the worker this way.